# Questions from a developer building an onboarding bot for Claude Enterprise

**I have automated invites for a Claude Console organization. Is there a new API to learn?**

No. Claude Enterprise (claude.ai) organizations call the same Admin API member and invite endpoints under `/v1/organizations/` that Claude Console organizations call. The two organization types authenticate with different Admin API keys, and Enterprise behavior has its own rules. Group and custom-role endpoints are also part of the Admin API, but only Claude Enterprise organizations have them.

**Which roles can the bot put on an invite?**

Only `user` and `managed`, and the same two values apply to role updates. The bot cannot make anyone an owner or a membership admin. Those administrative roles are assigned in claude.ai organization settings, and the API can neither modify nor remove a member who holds one.

**Can it invite a whole cohort early, at no cost in seats?**

That depends on the plan. Where the plan has a finite seat pool, every `pending` invite (one that has not been accepted) holds a seat. The seat comes back when the invite is withdrawn or expires. Where the plan has no seat pool, invites consume nothing.

**We use single sign-on. Will the bot's writes succeed?**

Check what the identity provider controls before writing any code:

| The identity provider... | Admin API call that returns 400 |
| --- | --- |
| provisions users automatically (JIT or SCIM) | Creating an invite |
| manages roles (advanced SSO or advanced SCIM provisioning) | Updating a role |
| manages membership (SCIM provisioning) | Removing a member |

Under JIT or SCIM, an invite bot has no job to do, because the identity provider already provisions users.

**Which key does it need?**

An Enterprise Admin API key with `write:members` covers member and invite `POST` and `DELETE` requests, and `read:members` covers the matching `GET` requests.